A crossword publisher's engineer keeps a wiki table of every Claude Platform piece behind the clue-writing tool, with one column copied from each piece's HIPAA status. One cell stumps him. The stored setup holds a name, a model ID and a system prompt rather than any conversation, so he guesses that it might be rated differently from the runs that use it.

That stored setup is an agent configuration in Claude Managed Agents (beta): a reusable, versioned bundle of model, system prompt, tools, MCP servers and skills. It has no separate rating. Managed Agents is not eligible for HIPAA, and the ineligibility applies to all of its sub-features, agent configurations included. The endpoints covered are `/v1/agents`, `/v1/sessions` and `/v1/environments`.

He enters "Not eligible" in that cell, and the same words go in every other row that belongs to Managed Agents.